**Q: I want to show users a "Claude took too long" message in my PHP app. Which class goes in the `catch` block once the timeouts and retries are all spent?**

Catch `Anthropic\Core\Exceptions\APIConnectionException`. The Claude API PHP SDK retries a timed-out attempt, up to `maxRetries` times (2 by default), and throws this exception when the attempts are used up:

```php
use Anthropic\Core\Exceptions\APIConnectionException;

try {
    $message = $client->messages->create(
        model: 'claude-opus-5-6',
        maxTokens: 1024,
        messages: [['role' => 'user', 'content' => 'Hello']],
    );
} catch (APIConnectionException $e) {
    echo "Claude took too long\n";
}
```

The timeout has to be set on the HTTP client, for example `'transporter' => new GuzzleClient(['timeout' => 5.0])`, because the SDK's `'timeout'` option is not enforced. One case differs: a Guzzle `'read_timeout'` error during a stream comes from the HTTP client, not the SDK.